**We were going to treat Claude's batch output as our archive and fetch it again whenever we need it. I assumed it's kept indefinitely. Right?**

No. Results from the Message Batches API, Claude Platform's asynchronous batch endpoint for Messages API requests, are available for 29 days. The clock starts at the batch's creation, not at the moment processing ends. Because processing can take up to 24 hours, the time left after completion can be about a day shorter than 29 days. Download the results once the batch has ended and save them in your own storage. In the Java SDK, `client.messages().batches().resultsStreaming(batch.id())` reads them, where `batch` is the `MessageBatch` object that the create call returned.